Marcus coordinates a food bank and keeps donations in one workspace table. He wants a second set of rows for volunteers in the same place, and he wants an obsolete column gone. In the Notion API, a database is a container whose data sources each own a schema and rows. The notion-api skill in the claude-tag-plugins repository lists `POST /data_sources` for adding another data source to an existing database:

```
POST /data_sources
{parent:{database_id}, title?, properties}
```

For the old column, Marcus calls `PATCH /data_sources/{id}`, which updates a data source's schema (`properties`), its `title`, or its trash status. Deleting a property is done by setting it to `null` in that request, so he sends the obsolete column's property with the value `null`.